Players in an online tabletop role-playing game stare at a half-finished paragraph while the AI narrator, Claude Fable 5.2, writes the next scene. The studio likes the writing and only wants it to arrive sooner.

Fast mode addresses output speed. Anthropic launched it for Claude Fable 5.2 and Claude Mythos 5.2 on November 9, 2026, offering up to 2.5x faster output at premium pricing. The 2.5x figure is an upper bound, and the studio needs to budget for the higher price.

At launch, fast mode for these models was available in Messages API requests on the Claude API, Claude Models on Google Cloud (Anthropic managed), Claude Models on Google Cloud (Google managed), and Microsoft Foundry, where it came as a separate deployment. Amazon Bedrock and Claude Platform on AWS offered Claude Fable 5.2 but were not among the platforms listed for fast mode.